**Making citations verifiable by a grader**

A citation becomes testable when it carries an exact string to look for: a checker opens the URL, searches for that string and judges whether it backs the claim. The Claude Cookbook guide of May 3, 2026 arranged this through instructions to the agent that writes the brief, including:

```
The quote must be copied character-for-character from the page. Cite no more than 6 sources total.
```

Those lines sat in the writer agent's system prompt, and the checker they served was the Outcomes grader in Claude Managed Agents (beta).